During a long refactoring session, Marcus wonders how much of his conversation is being reused from cache and how much is being cached all over again. He would like numbers for this one session.

Claude Code 2.1.251 added a per-session prompt-cache line to the `/cost` command. Marcus types:

```
/cost
```

The line reports four things about the prompt cache: the hit ratio, the misses, the tokens re-cached, and whether the cache is warm or cold.

Marcus also keeps a status line script. For scripts like his, the same version added a matching `prompt_cache` object, so the cache information that `/cost` shows on request is available to the status line as well. In both places it matches the per-session view that arrived in 2.1.251.